A small publisher of board game rulebooks believes the same Claude user has copied its text on three occasions. The editor, Tobias, wonders whether reporting each case is pointless, or whether anything can happen to an account that keeps doing it.

Reporting can have consequences for the account. When Anthropic receives notices that a Claude user is infringing copyright, the action it takes may include restricting or terminating the accounts of repeat infringers. This happens in appropriate circumstances, so it is a possible outcome and not an automatic result of a notice. Anthropic acts under the U.S. Digital Millennium Copyright Act (DMCA) or applicable local copyright laws, as well as the EU Digital Services Act.

Tobias can send Anthropic a written notice of the alleged infringement, by online form or by mail, describing the rulebook and where the material is located on the platform.